**Timeline: What Happens Before a Claude API Request and What Happens During One**

Imagine an airline employee asking a Claude-based assistant about this week's baggage rules. The answer depends on events from two separate periods.

*Long before the question: training*

1. **Pretraining.** The process starts with a large corpus of unlabeled text, on which the language model receives its initial training.
2. **Refinement.** Fine-tuning (further training on additional data) and RLHF (reinforcement learning from human feedback) come afterwards. Their job is to refine the pretrained model so that it is more useful for many kinds of tasks.

What comes out of this period is a large language model (LLM), meaning an AI language model that has many parameters and has learned from vast amounts of text. LLMs can summarize information, answer questions and write human-like text, among other useful tasks. Claude rests on an LLM that went through both fine-tuning and RLHF.

*At the moment of the question: runtime*

Suppose the airline uses retrieval augmented generation (RAG), a technique that pairs information retrieval with text generation.

3. **Query.** The employee's question arrives, and only now is any external data fetched.
4. **Retrieval.** Passages relevant to the question are pulled from the airline's knowledge base. This has to finish before the answer is generated.
5. **Handoff.** The passages go to the model together with the original question.
6. **Generation.** The model lets that material guide what it writes.

The baggage rules from step 4 land in the context window, the text a model can look back on while it generates. They do not become training data. Training data is the large corpus that the model learned from in the first period, whereas the context window works like a working memory in the second.